**The `vN/` directory**

`vN/` is the folder for round N of eval hill-climbing, the loop that repeatedly edits a Claude-powered app and re-scores it on a fixed eval. For a round that iterates on a skill file, it contains:

```
vN/
  change.patch               the round's diff
  skill.md                   full copy of the artifact after the change
  results.jsonl              per-case results
  summary.json               the aggregate
  traces/<id>_rep<k>.json    one transcript per case and rep
```

The snapshot is whatever artifact is being iterated on, so `skill.md` is only one example; a system prompt would be copied there in the same way.